**Comparison: Work at Anthropic Before and With Claude Cowork**

Anthropic reported the following changes for three of its internal teams. All figures are the company's own.

| Team | Task | Before | With Claude Cowork |
|---|---|---|---|
| Finance and strategy | Development velocity | Weeks | Hours |
| Finance and strategy | Alerts | Raw metric | Likely driver shown beside the metric that moved |
| Legal | Regulatory monitoring across dozens of jurisdictions | Read everything | Read what Claude flagged and decide |
| Legal | Biweekly updates for the executive team | The better part of a day | A fraction of that |
| Sales | Call prep | Thirty minutes of manual research | Done in the background during the previous call |
| Sales | Filing a ticket | Three to five minutes | Thirty seconds |

The mechanisms behind the rows differ. Legal's updates sped up because Claude synthesizes intake tickets, Slack threads and matter status before anyone opens a document. The sales ticket figure comes from pasting a customer Slack thread into Claude Cowork, which summarizes it, creates the ticket and, after approval, posts it to the finance-tickets channel. Call prep is one of five skills in the sales plugin, alongside post-call follow-up, competitive intelligence, asset creation and a morning briefing that Anthropic says organizes the day in about two minutes.

Other outcomes have no before-and-after figure. Non-technical staff build interactive dashboards without filing a ticket. An account executive's book-of-business dashboard, showing credit usage, per-account ARR (annual recurring revenue), momentum indicators and drill-downs, was picked up by his manager to view every rep on her team. In sales, a team member bulk-corrected a field that was wrong in hundreds of Salesforce records.